**Which NuGet package is the official one?**

Tomás leads a small team building a booking system for a chain of dance studios. He searches NuGet for a C# library to talk to Claude, finds more than one similarly named result, and wants to be sure the team picks the one Anthropic itself publishes.

The official Anthropic SDK for C# is the NuGet package named simply `Anthropic`. The version number matters: the package is the official SDK as of version 10 and later. Releases numbered 3.X and below under that same name were a different library, the tryAGI community-built SDK, which now lives at `tryAGI.Anthropic`.

Tomás installs it with:

```bash
dotnet add package Anthropic
```

He then checks that the project references version 10 or higher, which confirms that the team is on the official SDK for the Claude API.